The redesigned Claude projects experience entered beta on Team and Enterprise plans, as Anthropic announced on November 30, 2026. A project in this design is a single conversation that holds a piece of work which would otherwise be spread over several separate chats. Anthropic describes the range of that work as running from research and documents to code.